A lab manager asks Claude to mark the important passages in a 45-page equipment manual and to make sure the highlights sit correctly. Claude has to read before it marks and check afterward. The view-pdf skill in Anthropic's pdf-viewer plugin gives its `interact` tool two extraction actions for these steps. `get_text` extracts text from page ranges, with a maximum of 20 pages, so one range cannot cover the whole manual. The skill says `get_text` is for reading content to decide what to annotate, not for summarization; a plain summary request goes to the native Read tool instead. `get_screenshot` captures a page as an image, and the skill uses it to verify annotations once they have been added.